The user profile ID in linked billing (beta) identifies which customer Anthropic bills for a platform's Claude request. A platform must use the same ID to start a customer's link and to make that customer's requests. A customer-paid request that names a profile with no link is refused with a 403 error, even when the customer's Claude Console shows the platform as Linked. A customer-paid request that names the profile of another of the platform's customers is billed to that other customer.